Aisha manages the office of a small nonprofit. The staff handbook sits in Notion, grant drafts are in Google Drive, and events are scheduled in Google Calendar. Colleagues keep pasting passages from these tools into their conversations with Claude, and she wants it to have direct access.

For knowledge and docs, Claude Tag has connection guides for two services: Notion and Google. The Connect Google guide covers Drive, Calendar and Gmail together, so Aisha follows that one plus Connect Notion. Both describe the dedicated account to create, the credential to paste into the connect form, and the **Allowed websites** value, the URL to allow.

She should connect an account made for Claude, such as `claude@yourcompany.example.com`. If she used her own Google login, whatever that account can reach would be available through Claude to everyone in the channels where the connector applies.